**I juggle several AWS accounts in one terminal. Any preflight before running the EFS storage setup file?**

Two checks come first, and they apply to both the CloudFormation and Terraform versions of the Enterprise Frontier Safeguards (EFS, in beta) customer-owned storage file.

First, save the file in a folder that has nothing else in it. Terraform loads every `.tf` file in the folder, so a stray file there would be picked up along with the setup file.

Second, ask AWS which account you're working in:

```bash
aws sts get-caller-identity
```

The output has to show the AWS account meant to hold your Amazon S3 bucket. Only when it does should you run the prefilled commands from the Claude Console's **Connect storage** dialog.